Players type a rules question into a board-game companion app and get one answer back. The developer, building on Claude Managed Agents (beta), is tempted to give the answering agent some teammates.

Managed Agents has two ways to use other agents: a roster (`subagents.predefined_agents`, the agents it delegates to) and dynamic workflows (background runs of many agents in phases). Neither fits here. Simple or single-step agents, and agents that answer one question at a time with no fan-out, do their own work.

Two cases differ. If a question needs so much reading that the agent delegates it to copies of itself, say across many expansion rulebooks, it gets a roster with `workflows: {"type": "disabled"}`. If the app's owner asks for a team of helpers or specialists, that team still gets workflows, along with a session budget, since every agent in a run uses tokens.